"Transfer files with connectors" is the title of an entry in Claude's changelog. The entry announced the general availability of file transfers with connectors, a feature that moves files between Claude and apps the user has connected to it. The transfers run in two directions: a user can ask Claude to send their files to a supported connected app, and can also ask it to save files from such an app.